# Monitoring guide: counting compactions in production

A dashboard for long-running agents should show how often history gets compacted, meaning replaced by a summary. The signal depends on the product.

## Managed Agents

Count `agent.thread_context_compacted` events. Managed Agents emits one for every compaction of a session's conversation history, so three events in a session mean three compactions.

## Messages API

Threshold compaction (beta) reports through a `compaction` block in the response content. The block alone does not prove success: when its `content` is `null`, no summary was written. Keep two counters, as in this Python SDK fragment:

```python
summaries_written = 0
summaries_missing = 0

for block in response.content:
    if block.type == "compaction":
        if block.content is None:
            summaries_missing += 1
        else:
            summaries_written += 1
```

## When the missing count rises

Check whether the affected requests include `tools`. The model named in the request, for example Claude Opus 5.6, runs an internal summarization step, and with tools defined it occasionally calls one there instead of producing the summary.

The preventive measure is to set `instructions` to a prompt that tells the model outright not to call tools, for example:

```text
Summarize the transcript inside <summary></summary> tags. Include relevant information in the summary for continuing the task in the next context window. Do not call any tools while writing this summary; respond with text only.
```

One exception affects how the dashboard should be read. A message thread doesn't accept `instructions`, so this fix cannot be applied to thread traffic, which is best charted separately.